`HKLM\SOFTWARE\Policies\Claude` is Claude Desktop's machine policy location on Windows, and when machine policy (`HKLM`) is present the app ignores user policy (`HKCU`). To vary configuration per user group, keep that key empty and deliver every profile through user policy, or serve per-user configuration from a bootstrap server. An exported `.reg` file delivered through user policy needs a registry path starting with `HKEY_CURRENT_USER`, not `HKEY_LOCAL_MACHINE`.